**Checking OneLogin's Parameters and SSO tabs for a Claude email mismatch**

The Parameters and SSO tabs of the Claude app in the OneLogin Admin portal show whether SCIM provisioning and SAML single sign-on send the same email. Under Applications → [Claude app] → Parameters, the OneLogin value column reveals which user field SCIM sends as email. On the SSO tab, More Actions → Edit SAML Response or the SAML Attribute Statements section shows which field feeds the email attribute. Users → [User] then lets the admin compare one person's Username and Email. This check is for Enterprise plans and Console organizations using SCIM.